**Handing over a cost dashboard**

A podcast network is taking its Claude spending dashboard back from the agency that built it. The in-house developer wants the dashboard running on a secret that the agency never saw, with no gap in the numbers.

The dashboard authenticates with an Admin API key, which manages and reports on an organization but can't call Claude. Replacing one takes three steps, in this order:

1. Create a new key, following the creation steps for the kind of organization.
2. Switch the dashboard to the new key and check that its calls succeed.
3. Delete the old key.

The sequence is identical for a Console Admin API key (a Claude Console organization, `platform.claude.com`) and an Enterprise Admin API key (a Claude Enterprise organization, `claude.ai`). Because deletion comes last, the dashboard is proven on the new secret before the old one is gone.